Eggs ship in dozens at a wholesale bakery supplier, so its PHP ordering tool marks the quantity as a multiple of 12. Inspecting the schema that goes to Claude, the developer finds a plain integer, with the rule showing up only in the field's description text, and suspects a bug.

This is how the Claude PHP SDK treats certain rules in structured outputs, the Claude Platform feature for schema-based JSON replies. In the `#[Constrained]` attribute, `minimum`, `maximum`, `multipleOf`, `minLength` and `maxLength` are SDK-validated constraints; the API does not enforce them.

```php
#[Constrained(description: 'Eggs ordered', minimum: 12, multipleOf: 12)]
public int $eggCount;
```

For each of the five, the SDK takes the constraint out of the schema it sends, adds it to the end of the description, and validates the response against it. The check on the egg count thus happens in the PHP application once the response arrives.